Making Enter start a new line in Code, or changing or disabling a shortcut, became possible for third-party deployments of Claude Desktop with v18.35363.2 on 2026-12-04, provided that the Code tab is on. The defaults tracked the keyboard layout in that release. Pressing Ctrl+/ on Windows and Linux, or Cmd+/ on macOS, led to these options on the Settings page called Keyboard shortcuts.